Marco writes a weekly newsletter for cycling fans. He asked Claude Sonnet 4.6 who won a race held in the spring of 2026 and was unsure whether to print the reply.

He should not rely on it without checking. Each Claude model has a knowledge cutoff, meaning the point where its training data ends, and a model may be unaware of events or information from after that point. When asked about more recent events, it may not have accurate information. Claude Sonnet 4.6 was trained on data up until August 2025, so a 2026 race falls well past its cutoff. The same caution applies to every model: even Claude Opus 5.6, whose data runs to October 2026, may not know about anything later. Marco's practical step is to compare the event's date with the model's cutoff and confirm later results independently.